An operations administrator at a logistics firm sees traffic from several internal teams passing through one Claude Messages API integration. For a monthly report she wants to group requests by the class of service that handled them, and so far she has been asking each team what they think they used.

The response itself records the answer. In the `usage` object of a Messages API response, `service_tier` shows which tier the request used. Its value is `"standard"`, `"priority"` or `"batch"`, and it can also be null.

She asks the integration's developer to store the field with each log entry, using Python on the parsed response:

```python
tier = response["usage"].get("service_tier")
log_entry["tier"] = tier if tier is not None else "unreported"
```

Her report then has a column for each of the three tiers and a fourth for responses where the field was null.